Opening the whole internet is unnecessary for a Claude Managed Agents (beta) agent whose only tools are `web_search` and `web_fetch`, provided that the sites it needs are known. With `limited` networking, both tools follow the environment's host list, so the sites go there and `unrestricted` can be avoided. The access is not exclusive to the tools, because code in the sandbox can reach each listed host as well. That list is `allowed_hosts` (Java and PHP: `allowedHosts`; C# and Go: `AllowedHosts`).